In `external_key.failed` and `external_key.recovered` events, `data.id` is the ID of a customer-managed encryption key and begins with `ekey_`. A handler for Claude Platform organization webhooks (beta, Claude API) uses it as the `{external_key_id}` path value when validating the key:

```
POST /v1/organizations/external_keys/{external_key_id}/validate
```

Return `2xx` for the event first, and then make the call. Authenticate it with an Admin API key or an `org:admin` token.